**Code review: a sampling request built from follow-up sketches**

A TypeScript Model Context Protocol (MCP) server targeting SEP-1577 (Sampling With Tools, created 2025-09-30) builds this request for sampling, the feature through which a server obtains model output from the client:

```typescript
const request = {
  method: "sampling/createMessageStreamed",
  params: {
    messages,
    tools,
    toolChoice: { mode: "auto", allowed_tools: ["get_weather"] },
    format: {
      type: "json_schema",
      schema: { type: "array", minItems: 5, maxItems: 100 }
    }
  }
};
```

**Method.** `sampling/createMessageStreamed` appears in SEP-1577 only as a possible new method for a streaming follow-up, suggested together with notifications that carry a payload. It would have required delta types for results, like the streaming APIs of the Claude API and OpenAI API. The method the SEP extends is `sampling/createMessage`.

**`allowed_tools`.** This was one of two out-of-scope cache friendliness updates, the other being cache awareness. Its aim was to enable or disable tools without breaking context caching. The SEP sketched it under the tool choice field, similar to OpenAI's approach, as `interface ToolChoice { mode?: "auto" | "required"; allowed_tools?: string[] }`, but did not adopt it.

**`format`.** The `json_schema` param was another follow-up sketch, intended to permit schema types such as a top-level array that tool inputs rule out. What the SEP does enable is the common workaround of one tool with `tool_choice: "required"`, which guarantees a tool call whose inputs match the tool's input schema. Those inputs must be an object with properties, so the array needs a property name.

The revision below stays within SEP-1577, with `resultTool` holding that single tool. Any later additions should be checked against the current specification.

```typescript
const request = {
  method: "sampling/createMessage",
  params: { messages, tools: [resultTool], toolChoice: { mode: "required" } }
};
```